**Conversation at shift change: a key that may have leaked (Claude Managed Agents, beta)**

**Junior:** An agent printed something that looked like our shipping service's key. I deleted the credential from its vault. Are we done?

**Senior:** No. Deleting or archiving a vault or credential pulls the secret out of running sessions with no restart, but allow for a delay. Any token the agent already obtained with that secret is still in the sandbox. Rotate the key at the shipping service, which issued it.

**Junior:** I archived the agent as well, so at least it has stopped.

**Senior:** It has not. Sessions keep going after you archive their agent, after you pause or archive a deployment, and after you remove a vault or credential. Send `user.interrupt`, by itself. The model response halts right away, although a running tool call can complete first. The session then sits `idle` until your next message, unless a workflow run keeps it `running`. Nothing it already sent comes back.

**Junior:** My interrupt was rejected. I am working from home.

**Senior:** We have IP allowlisting on, the beta feature for the first-party Claude API. People and scripts at unlisted addresses cannot interrupt a session, so it keeps running. I will send it from the office. Missing addresses hurt elsewhere too: sessions waiting on tool results or approvals stay paused, and self-hosted sessions can stay queued or stall if workers or their sandboxes are left out.

**Junior:** Would the list have helped if a Claude key had leaked?

**Senior:** On covered Managed Agents endpoints, yes. It checks API keys and Workload Identity Federation access tokens alike, which makes stolen ones much harder to use. It will not contain an agent that holds a Claude API key or access token, so we never provide either, even in a vault.